**Custom `instructions` in threshold versus on-demand compaction**

Server-side compaction in the Claude API takes your own summarization prompt through its `instructions` parameter. What the summarizer reads depends on the kind of compaction when the model has preserved thinking (thinking blocks bound by signature to their conversation, as on Claude Fable 5.1 or Claude Sonnet 5.5):

- Threshold compaction with custom `instructions` produces its summary without the earlier thinking.
- On-demand compaction, the `compact-2026-09-04` beta, has a summarizer that always reads the earlier thinking.